**Bearer, Basic, and Body parameter credential types in Claude Tag**

Bearer, Basic, and Body parameter are credential types in the Claude Tag custom connector form. **Bearer** sends an API key or token in this header and fits most SaaS REST APIs:

```
Authorization: Bearer <token>
```

**Basic** uses HTTP Basic authentication:

```
Authorization: Basic <base64(user:password)>
```

**Body parameter** is for a token that the API expects in the request body or query string instead of a header.